**How do we stop running out of risk detection spend every day, and when can we check again once we have? Self-hosted Managed Agents, lots of agents selected.**

To stay under the daily spend limit, have an administrator select fewer agents for risk detection.

Once the limit is hit, the page says "Risk detection limit reached", and it can also show **Couldn't check any sessions**. The limit resets at 12:00 AM UTC, so convert that to your own time zone rather than assuming local midnight. After the reset, click **Run check** or wait for the daily check.

On a self-hosted Claude Managed Agents server, a check that reaches the spend limit sends no email about flagged sessions.